**Identity & Access permission and setting up role-based permissions in Claude Enterprise**

Identity & Access is an admin permission in Claude Enterprise custom roles. A custom role with Identity & Access set to Manage allows its holder to set up role-based permissions, which Owners and Primary Owners can also do. That permission doesn't cover every step of the setup. Enabling features at the organization level requires the Owner role, and changing member roles requires User Management set to Manage.